**Q: Can Claude go from a disease name all the way to a list of candidate compounds? What would it draw on?**

With the ToolUniverse integration, a desktop extension for the Claude Desktop App, Claude can run a target-to-candidate workflow. It queries disease-target associations through the OpenTargets API, retrieves protein structures from RCSB PDB and analyzes molecular interactions with ChEMBL compound data. It then predicts binding affinities with integrated ML models and generates research hypotheses for therapeutic development. A sample prompt:

```
Identify targets for hypercholesterolemia, prioritize one using evidence from OpenTargets and literature, then screen known drugs and close analogs, and rank candidates by predicted binding and ADMET tradeoffs. Provide intermediate evidence and a final shortlist.
```